**An Owner gave you a setup token: how does Docker Compose receive it?**

Holding a setup token for the correct tunnel changes the command that you run while fixing a Claude Enterprise MCP tunnel's domain or ID on Docker Compose. A prompt collects the token, and an exported environment variable hands it to setup. Start in the deployment directory:

```bash
(
  printf 'Setup token: '; read -rs API_TOKEN; echo
  export API_TOKEN
  docker compose run --rm -T -e API_TOKEN setup </dev/null
)
```

Expect `init completed successfully` as the log's last line. If you got no such token, drop the prompt and `API_TOKEN`, and use plain `docker compose run --rm -T setup`.